**Giving a Claude Code subagent the conversation so far**

When a subagent should begin with knowledge of what has already been covered, Claude Code can hand it the whole conversation in place of an empty context. The prompt cache for that conversation carries over as well. The mechanism is called forking, and the result is a forked subagent. To get one, the subagent is started with this setting:

```
subagent_type: "fork"
```